# One URI, used three times in an MCP App server

Three spots in the JavaScript MCP Apps quickstart server name the same address: the tool config's `_meta.ui.resourceUri`, the third argument to `registerAppResource`, and `uri` on the returned content entry. That address identifies the MCP App, the interactive dice UI shown in a Claude conversation, and a host reads it from the tool in order to fetch the resource. The quickstart writes the value once and reuses it as the constant `DICE_UI`, following the `ui://` scheme that MCP App resources use.

```js
const DICE_UI = 'ui://quickstart/dice'; // MCP App resources use the ui:// scheme
```